When the debits and credits of a payroll journal entry do not match, the gap points to an error in the figures that fed the entry. Posting the difference to a suspense account would make the entry appear balanced while concealing that error for good. Claude is therefore instructed to report the imbalance and halt. The rule belongs to payroll-prep, a skill in Anthropic's small-business plugin, and appears in its Books Sync reference.